**I was about to write a nightly job that flags new Claude workspaces created without our bucket. Is there something built in?**

There is. An organization on Enterprise Frontier Safeguards (EFS, in beta) can use a policy for new workspaces to require customer-owned storage, which keeps a workspace's Sealed Safety Data in a bucket in your own cloud account. The requirement covers every new workspace that keeps Sealed Safety Data.

Timing still needs attention. A workspace created with the bucket attached doesn't use it right away, so send only test requests with no sensitive data until you've confirmed that the change took effect. If other workspaces already send data to that bucket, ask your Anthropic account team before sending real traffic.